Searching for companies, getting one company, listing companies and listing related companies each correspond to a tool name in a Claude marketplace plugin built on public company data. Financial data has a tool of its own in the same list. The five names are:

```
search_companies
get_company
list_companies
list_related_companies
get_financials
```

All of them appear under Tools on the listing for the Quartr plugin.